**The `/v1/organizations/workspaces` path**

In the Claude platform's Workspaces API, documented at platform.claude.com, the path `/v1/organizations/workspaces` serves two operations that differ only in HTTP method. A GET request is the List Workspaces operation and lists the organization's workspaces. A POST request is the Create Workspace operation and makes a new one.

```
GET  /v1/organizations/workspaces
POST /v1/organizations/workspaces
```

Neither operation has a workspace ID in its path.